A solo developer has built a note-taking app that people use for free, and she now wants to charge for it. Paying customers should get certain features that free users don't, and each plan should cap how much a customer can use. She works with Claude and would like a plugin for this kind of job.

The Claude Marketplace lists one called Pmitz. Its listing describes its purpose as adding subscription plans, feature access and usage limits to an application with Pmitz. Those three items line up with her goal: plans for customers to subscribe to, control over who reaches which feature, and caps on use.

She also has a choice of where the work happens, since Pmitz can be used on her own server or in a sandbox. To get the plugin, she opens its Marketplace page and selects "Add to Claude", which opens in a new tab.